**Checklist: loading your own copy of `sec-default` from a folder**

The source of `sec-default`, Claude Code's security mod for organizations, is published in the `mods` folder of the anthropics/claude-code repository, with `hooks/register.ts` as its module. A copy loaded from a folder needs one edit.

**Delete the first four hooks.** They are the ones on:

- `state.set`
- `turn.step`
- `tool.run`
- `!ui.resolve`

**What they do in the built-in copy.** They enforce a stop. The engine treats them as absent until it reports that a mod the organization requires has stopped running. For as long as that report stands, they turn away new work with a single message, and they relent when the mod runs again or is no longer required. No report of this kind reaches the built-in copy on a person's own machine.

**Why they harm a folder copy.** Under any other name they cannot stop anything, and they are never treated as absent. Two effects follow. Nearly every event, including each model request, goes through the copy. Other plugins that call `$.vcs.diff` also get no patches back.

**The rest of the hook list.** Apart from those four, the mod covers a broad range: `classic.*` and `settings.*`; prompt events such as `prompt.section`, `prompt.compose` and `prompt.submit`; tool events from `tool.describe` and `tool.register` to `tool.check` and `tool.judge`; agent events such as `agent.offer` and `agent.spawn`; `fs.write`, `fs.stat` and `fs.list`; `process.run` and `process.spawn`; `env.get` and `env.set`; `vcs` events such as `vcs.diff`; `wasm.compile`, `telemetry.log` and `plugin.register`.